`/search-terms` is a Google Ads command in Windsor.ai for Paid Media, the Claude marketplace plugin made by Windsor.ai. It finds search terms that spend money without converting. It then pushes those terms as negative keywords, which are terms excluded from triggering ads, but only after the user confirms.